Mapping where data flows in a weather-alert service, an architect draws a box around the company's own agent server and assumes that transcripts never leave it. One of the agents reads configuration files, and a database password sometimes shows up in the output.

If risk detection is on, the map needs another arrow. In self-hosted Claude Managed Agents, risk detection is Claude's daily review of agent sessions, and a check sends the content of each session that it reviews to the organization's inference provider. That content includes any credential that appears in a tool result, so the password would travel with the reviewed session. The reviews are calls to Claude Haiku 5.5 through that provider. Credential vaults, which keep credentials out of the agent's prompt and sandbox, can be used together with risk detection.